**Q: Payroll in the retiring QuickBooks connector: strictly look-but-don't-touch?**

Mostly, but not entirely. The listing for "[Retiring] Intuit QuickBooks" promises fast read-only answers on payroll and on QuickBooks Capital. On the read side, you can look up payroll details, check your QuickBooks Capital loans and see peer lending benchmarks. Two payroll changes are named as well, for when you need them: adding an employee and setting base pay. For QuickBooks Capital, the listing mentions only checking information. This Claude connector is due to stop working in January 2027.